**Q: My understanding is that once Claude Science lives inside Claude, a labmate can continue an analysis I started, as long as we're on a Team plan. Correct?**

Yes. Anthropic's December 15, 2026 announcement said that with Claude Science moving from its standalone app into Claude on web and desktop, users on Team and Enterprise plans can share their work so that colleagues can pick up where they left off. Your Team plan qualifies. Sharing was described specifically for those two plan types, and Anthropic listed it among the ways that the move into Claude makes Claude Science easier to use.